**Q: I keep local copies of memories from a Managed Agents memory store on Amazon Bedrock. What's the cheapest way, in terms of data fetched, to tell whether one has changed?**

Compare two fields instead of downloading the text. In the beta Managed Agents memory store API, a memory is represented by a `BetaManagedAgentsMemory` object, and its `content_size_bytes` and `content_sha256` fields are always set. That holds even for responses using `view=basic`, where `content` is `null`.

Save both values next to each local copy. When you next receive the memory object, check them against what you saved, and fetch the content only if they differ. Since `basic` is the default view on list, create and update operations, those responses already give you what the comparison needs.